**I copied my hostnames from the MCP allowlist into the egress allowlist on self-hosted Claude Managed Agents. Same entries, same ports, yes?**

Not for entries without a port. In `mcp.allowed_hostnames`, which lists the MCP servers that the server can connect to, a bare hostname allows every port.

`egress.allowed_hostnames` is stricter. It lists the exact public hostnames that sandboxes can reach through the egress gateway, and there a bare entry such as `api.example.com` allows port 443 for `https` URLs and port 80 for `http` URLs. A copied host that serves on 8443 needs the form `api.example.com:8443`, which allows that port alone. Watch the reverse copy too: a bare egress entry moved into the MCP list opens all ports on that host. The egress list also needs `egress.gateway_enabled: true`, or the server won't start.